The `&&` operators in the Helm command below make the rollout restart conditional. A Claude Enterprise MCP tunnel starts serving the certificate from a certificate authority (CA) that setup added only if OpenSSL 3 verifies `tls.crt` against `ca.crt`, the CA file exported earlier from the `mcp-tunnel` Secret.

```bash
kubectl -n mcp-tunnel get secret mcp-tunnel -o jsonpath='{.data.tls\.crt}' | base64 -d |
  openssl verify -no-CApath -no-CAstore -CAfile ca.crt &&
  kubectl -n mcp-tunnel rollout restart deployment/mcp-tunnel &&
  kubectl -n mcp-tunnel rollout status deployment/mcp-tunnel
```

Without `OK` in the output, don't continue and revoke nothing.